Whenever a guest mentions an allergy, a restaurant's catering planner adds one line, such as "Avoid peanuts in every suggestion," to the end of its system prompt. The edit is tiny, but the next Messages API request processes the whole long conversation afresh.

The size of the edit is irrelevant to prompt caching. The cache matches a hash of the request prefix, built from `tools`, then `system`, then `messages`, so the top-level `system` field sits close to the start. One extra sentence yields a new hash, and the request misses the cache for the system prompt and for all cached messages behind it.

Leave `system` alone and append a mid-conversation system message, which models such as Claude Opus 5.6 and Claude Sonnet 5.6 support:

```json
{"role": "system", "content": "Avoid peanuts in every suggestion."}
```

On a model without that support, either migrate or use the top-level `system` field.